Replacement, not merging, is what happens when you override the query string or body of a call in the Anthropic TypeScript SDK (`@anthropic-ai/sdk`). Query parameters that the method normally sends disappear unless you list them again, and an overridden body keeps nothing of the original, which costs `client.messages.create()` its `model` and `messages`. The request options that behave this way are `query` and `body`. On `client.messages.create()`, an extra parameter can sit beside the regular ones instead:

```typescript
client.messages.create({
  // ...
  // @ts-expect-error baz is not yet public
  baz: "undocumented option"
});
```